A hash ties an artifact version's metadata to its downloaded body in the Claude Compliance API. The body is returned in the `content` field by this endpoint:

```
GET /v1/compliance/apps/artifacts/{artifact_version_id}/content
```

The metadata object, `ArtifactRetrieveResponse`, carries a value that matches that field: a lowercase hex MD5 of the artifact content in UTF-8 encoding. The field holding this hash is named `md5`.